Turning meetings into shipped work and structured knowledge is the purpose that one product claims for itself in the Claude marketplace on claude.com. That product is Tana. The short line at the top of its marketplace page reads "Your meetings, decisions, and docs as Claude context." The statement about shipped work and structured knowledge is Tana's own description of what it does, as published in its listing.